**Q: I've built a few agents and don't trust a single pass. In the agent-sdk-workshop's Account Intelligence breakout, can I get the briefing's claims double-checked before the sales rep sees them?**

Yes. One of the suggested experiments is to add the `verifier` sub-agent, a helper that works alongside the main briefing agent. You have it fact-check claims against the account's interaction history, meaning the mock QBR (quarterly business review) notes and support touchpoints, before those claims go into the renewal briefing. The question to answer is whether the `verifier` catches anything that the main agent got wrong. It is framed as an experiment, so the result isn't promised in advance. Run a test prompt such as the briefing on Pelledryn Data Sciences (A-2201) with the `verifier` added and look at what it finds.